An engineer on a property management platform keeps each landlord's Claude credentials in an ordinary database table that a dozen internal services can query. One morning a token turns up in a shared log.

These are Linked billing tokens, from the Claude Platform OAuth beta, and anyone who holds a customer's access token can bill that customer until the token expires. Each customer's access token, refresh token (used to obtain new access tokens) and both expiry times belong in a secret store that only the refreshing service can read.

For the token in the log, order matters: unlink that landlord first, then link them again. A lost refresh token is a different case. If the engineer's migration to the secret store drops one, the remedy is to link that customer again.